"I never got my confirmation" is now the most common complaint reaching the support lead at a bicycle parts store. Some messages come back undelivered, others vanish without a trace, and her manager has started asking about switching to a different company for sending mail.

The Transactional Email & Deliverability - Automations.app plugin, listed in the Claude marketplace on claude.com, addresses both halves of this. According to its listing, the plugin diagnoses missing emails, bounces (messages returned undelivered), SPF, DKIM, and DMARC, the last three being email authentication standards. The listing also says it plans a safe provider migration, meaning a move from one email provider to another. For the store, the diagnosis applies to the vanished and returned confirmations, and the migration planning applies if the manager decides to change providers.